**Q: We're weighing BYOS for our Zoom Video SDK app. I was about to start on a webhook handler and a download job to move recordings into S3. What does BYOS actually save us?**

It saves you that code. BYOS (Bring Your Own Storage) has Zoom write Video SDK cloud recordings directly to your Amazon S3 bucket, and the Video SDK skill in the partner-built Zoom plugin (anthropics/knowledge-work-plugins) lists three key benefits. Download bandwidth costs are zero. Storage is direct, happening during recording. Setup is config-only, so no webhook or download code is needed. The feature does require a Video SDK account with the Cloud Recording add-on, which Universal Credit includes, and an AWS S3 bucket.